**How does Claude Cowork see my calendar and messages for a daily briefing? I'd like to know who decides what it gets into.**

Claude reaches your systems through connectors. In Claude Cowork, you add one connector for each tool you want Claude to use, so a briefing drawing on a calendar, Slack and Gmail means adding a connector for each of the three. Working directly with your systems makes Claude more capable at this job. As for who decides, you do: permissions and access are under your control, and you choose which tools to connect for the briefing.